**Q: People keep saying MCP is going "stateless." What does that word actually mean at the protocol level?**

SEP-2575, "Make MCP Stateless" (a Model Context Protocol proposal created 2025-06-18, status Final), uses Wikipedia's definition. A stateless protocol is one in which the receiver must not retain session state from previous requests. The sender transfers the relevant session state to the receiver so that every request can be understood in isolation, without reference to anything the receiver kept from earlier requests. Earlier MCP did not meet this definition by default, because its initialization handshake established session state that lasted for the connection. The proposal removes that handshake so each request can be processed independently.